**What named error codes does the Claude API's Organization reference define, and how do they map to HTTP statuses?**

There are five. Each comes with its own details object, and that object carries the `error_code` string.

| `error_code` | HTTP status | Details object |
|---|---|---|
| `org_member_limit_exceeded` | 400 | `OrgMemberLimitExceededErrorDetails` |
| `api_key_requester_unconfirmed` | 403 | `APIKeyRequesterUnconfirmedErrorDetails` |
| `rbac_role_not_found` | 404 | `RBACRoleNotFoundErrorDetails` |
| `concurrent_membership_change` | 409 | `ConcurrentMembershipChangeErrorDetails` |
| `change_outcome_unknown` | 503 | `ChangeOutcomeUnknownErrorDetails` |

For example, a `concurrent_membership_change` error arrives with status 409, and its `details` is a `ConcurrentMembershipChangeErrorDetails` object whose `error_code` is `"concurrent_membership_change"`. No two of the five codes share a status.